# Configuration review: an organization's telemetry change in Claude for Government

An organization owner proposed four edits on the Claude for Government **Config** page, all concerning the telemetry that the products send to the agency's OpenTelemetry collector. The reviewer's comments follow.

**Proposal 1: authenticate with `otlpHeadersHelper`.**
Rejected. Claude for Government delivers neither `otlpHeadersHelper` nor `otlpAuthMode`. The collector's token belongs in **Telemetry headers** (all products, none by default), for example in an Authorization header. Those headers reach each member's app, which transmits telemetry directly, so the token should be limited to sending data to the collector.

**Proposal 2: add a second header later by entering only the new one.**
Needs a fix. A save of **Telemetry headers** swaps out every stored header for the ones just typed. Whenever a header is added or changed, all of them have to be entered again.

**Proposal 3: set an environment name in Telemetry resource attributes for the organization.**
Needs a fix. This setting (all products, not set by default) puts labels on every record so the collector can tell where it came from. The tenant already sets an agency name, and a list defined at an organization or group replaces the inherited one. List the agency name alongside the environment name.

**Proposal 4: raise Application event level (Claude Desktop) to Debug to see conversation titles.**
Incomplete. The setting governs how much of Claude Desktop's event log accompanies usage telemetry: **Off**, **Errors only** (default), **Warnings and errors**, **Informational**, or **Debug**. The last two both include titles, yet the title text goes out only when **Prompts** is selected in **Telemetry content capture**. That setting captures nothing by default and also offers **Claude's responses**, **Tool inputs**, **Tool results**, and **Full requests and responses**. Captured content reaches only the agency's collector and is never sent to Anthropic.